A leadership review is coming up on Friday, and Greta, a finance manager at a bicycle manufacturer, needs a year-ahead outlook with good and bad cases. She has her model in a folder that the Claude desktop app can access, but she is unsure how to word the request so nothing gets missed.

Claude Academy recommends a ready-made prompt for forecast scenarios, which she can copy into Claude:

```
Pull the latest actuals into the driver model, extend it through the next four quarters, and run base, upside, and downside scenarios. For each scenario list the assumptions you changed and by how much, then write a one-page memo explaining what drives the difference between them in plain English for the leadership review.
```

The driver model is her forecast model built on business drivers. One request covers the actuals, the four-quarter extension, three scenarios, the assumption list and the memo.